**Q: I manage everything on my Mac with Homebrew. I noticed both `claude-code` and `claude-code@latest`. What separates them?**

They follow different release channels of Claude Code. The `claude-code` cask tracks the stable channel, which typically runs about a week behind and skips releases with major regressions. The `claude-code@latest` cask tracks the latest channel and receives each new version as soon as it ships.

The standard Homebrew command installs the stable one:

```bash
brew install --cask claude-code
```

Pick stable if you can wait roughly a week in exchange for skipping releases with major regressions, and pick `claude-code@latest` if you want new versions immediately. With either cask, Homebrew installations do not auto-update, so you run the upgrade yourself.